Research, customer data, and operations are ordinary parts of running a small business, and an owner may want to bring AI into them while remaining faithful to the company's mission and values. Claude Academy addresses this need by applying the 4D Framework of Delegation, Description, Discernment, and Diligence to such tasks. The resource that does this is "AI Fluency for small businesses".